Passing only a context and a batch ID is not enough when calling a Claude message batch method from Go. An extra argument follows the ID, and with no options to set it is simply an empty struct literal. The Anthropic Go SDK applies this convention across its Message Batches methods, using types such as `anthropic.MessageBatchGetParams` and `anthropic.MessageBatchResultsParams`.

```go
batch, err = client.Messages.Batches.Get(ctx, batch.ID, anthropic.MessageBatchGetParams{})
stream := client.Messages.Batches.ResultsStreaming(ctx, batch.ID, anthropic.MessageBatchResultsParams{})
```